A QA tester lets Claude Code operate apps on his Mac to check a release. After an update, some clicks that went through before are now refused, and in certain apps Claude can only look. He also runs shell work in auto mode and wants to know whether anything changed there.

Both observations trace to Claude Code 2.1.336. That release updated computer use on macOS, the feature that lets Claude work in apps on the computer, to newer safety rules. As a result, more clicks are refused and some apps are view only. Separately, the release changed auto mode to review more Bash and PowerShell commands. The refused clicks and view-only apps he sees are the effect of the newer rules, and more of his shell commands now pass through auto mode's review.